**Summarizing email threads with the Microsoft 365 connector**

The Microsoft 365 connector lets Claude summarize long Outlook email threads. Describe the thread by its topic in a prompt such as "Summarize the email thread about the vendor selection process." Claude reads the thread and provides a summary with key points and decisions. Outlook email is included with both connection types, a work or school account and a personal Microsoft account.